**A pre-send checklist for Claude for Nonprofits drafts**

*Quick one: what do I check before sending something Claude drafted?*

Claude for Nonprofits, used in Claude Cowork, can bring a draft right up to the point of sending. Put three questions to the draft first:

1. **Is each claim sourced?** You should be able to check a source for every figure and claim.
2. **Is each gap marked?** Anywhere a figure, name, or date is missing, there should be a placeholder in brackets.
3. **Is any fact stated that you didn't provide?** When you find one, ask Claude where it came from.